**Code review: matcher values in a Claude apps gateway policy**

A pull request adds three managed policies to `gateway.yaml`. In the Claude apps gateway, a policy's `match` block selects which signed-in users receive its Claude Code settings.

```yaml
managed:
  policies:
    - match: { groups: [] }
      cli:
        availableModels: [opus, sonnet]
    - match: { email_domain: "example.com, example.org" }
      cli:
        permissions: { deny: ["WebFetch"] }
    - match: { email_domain: "" }
      cli:
        availableModels: [sonnet]
```

**First policy: blocking.** An empty `groups` list stops the gateway at boot with an error that names the field. The same happens for an empty entry inside `groups`, so `groups: [opus-users, ""]` would fail too. Fill in the group name from the identity provider, for example `groups: [opus-users]`.

**Second policy: blocking.** `email_domain` holds one bare domain. This value has a comma and whitespace, and either one is enough to stop the boot, as is an `@` inside the value. The gateway first trims the string and removes a single leading `@`, so `"@example.com"` passes, but `example.com` is the form to write.

**Third policy: blocking.** An empty `email_domain` is also refused. If the intent is a policy for all users, the catch-all form is `match: {}`.

**Outside the diff.** The boot check also covers the `admin_groups` list, where an empty entry stops the gateway in the same way.

**Why these may have slipped through earlier.** Gateways before v2.1.232 started with such values. On those versions, a policy with an empty `email_domain` and no `groups` list, like the third one here, matched every authenticated user, and an empty `admin_groups` entry could grant admin access. A file that booted on one of those versions can therefore fail after an upgrade to v2.1.232 or later.